A brand protection manager routinely signs off on the copyright complaints her company sends. Now the company wants to contest a removal of its own content, and a colleague asks whether her approval is enough. The takedown skill in the ip-legal plugin of Anthropic's claude-for-legal repository answers from the practice profile, the setup file that the plugin's cold-start interview writes to record a team's enforcement posture, portfolio and approval matrix.

In `/ip-legal:takedown --counter`, the gate shown before delivery names an approver taken from Enforcement posture → Approval matrix in that profile. The gate notes that counter-notices generally route above the "DMCA takedown (ordinary)" approver. Its reason is the federal-jurisdiction admission: signing a counter-notice consents to being sued in federal court. The manager's usual sign-off may therefore not suffice, and her company's matrix determines who approves.